**Every Python example for Claude that I've seen uses an API key. Is that the only way to authenticate, or can we federate identities?**

An API key is not your only choice. Workload Identity Federation is among the authentication options for calling the Claude API with the Anthropic Python SDK.

Keys dominate the examples because they are what the client picks up by default: the `api_key` argument of `Anthropic(...)` falls back to the `ANTHROPIC_API_KEY` environment variable. To set up Workload Identity Federation, or to compare it with the other options, go to the Authentication page for Claude Platform, which covers the available methods.